The Sent connector for Claude, which sends and manages customer messages across SMS, WhatsApp and RCS, includes an analytics feature. With it Claude can view the deliverability rate, message volume over time and the total number of contacts. The connector's dashboard tools are `dashboard.deliverability`, `dashboard.messages_sent` and `dashboard.contacts`.